**A state-machine view of streamed `tool_use` blocks in the Claude Messages API**

Each tool call that Claude streams passes through three states: opened, filling and closed. One event type drives each state, and each event calls for one action from the client.

| State | Event | Client action |
| --- | --- | --- |
| Opened | `content_block_start` with `type: "tool_use"` | Create an empty buffer: `input_json = ""` |
| Filling | `content_block_delta` with `type: "input_json_delta"` | Append: `input_json += event.delta.partial_json` |
| Closed | `content_block_stop` | Parse the buffer, with a guard against failure |

In the opened state the event already carries `input: {}`. That empty object reserves the block's position in the content array and says nothing about the arguments Claude will send. The arguments come afterward as `partial_json` strings. An object at the start followed by strings is a deliberate part of the design, so the buffer begins as an empty string and never copies the placeholder.

The closed state is where the complete input first exists. Joining all the fragments in order and parsing the result yields the tool's input.

Fine-grained tool streaming, which is available on every model and is turned on by setting `eager_input_streaming` to `true` on a user-defined tool in a streaming request, leaves this machine untouched. The events, their format and the three actions are the same as in standard tool-use streaming. The difference lies in what the client may assume at the final transition. With fine-grained streaming the server forwards fragments without buffering or validating them, so the joined string might not be valid JSON. The closed state therefore has two outcomes, parsed input or an unparseable string, and the client needs code for both.